Three regional teams at a moving company each have their own Claude workspace for a quote-estimating assistant, and one shared build pipeline serves them. The developer's template for granting that pipeline access has no field at all for where the access applies.

It needs one. The grant is a federation rule in Workload Identity Federation (WIF), which lets JWTs from a registered identity provider mint tokens that act as a service account. A create request to the Claude Admin API must contain either `workspace_id` or `applies_to_all_workspaces: true`.

Choosing `workspace_id` enables the rule in that workspace at creation, which suits a rollout that starts with one region. The remaining regions can be attached afterward through the `/federation_rules/{rule_id}/workspaces` subresource under `/v1/organizations`. Separately, the service account must be a member of a workspace before federated tokens can act in it. All these requests authenticate with an `org:admin` OAuth token.